The `anthropic-beta` header must carry `admin-user-sign-out-2026-10-08` when the Admin API's beta sign-out endpoint for Claude Enterprise is called over raw HTTP. The request has no body:

```http
POST /v1/organizations/users/{user_id}/sign_out
anthropic-beta: admin-user-sign-out-2026-10-08
```

Send it to `https://api.anthropic.com` together with the `anthropic-version` header and a key that has `write:members`. Omitting the beta header returns 400, with a message naming the value. Raw HTTP is for SDK or `ant` CLI versions that lack the endpoint; versions that include it add the header themselves.